Luis builds software for a homeowners' association that meets over Zoom. His tool has to silence a noisy attendee, and it also has to find out who is running the meeting. He expects two separate kinds of object.

The Zoom plugin's Windows Meeting SDK guide, in anthropics/knowledge-work-plugins, explains that controllers (the per-feature objects obtained from the meeting service) carry both kinds of method. Actions change state:

```cpp
audioCtrl->MuteAudio(userId, true);        // DO something
chatCtrl->SendChatTo(L"user", L"hello");   // DO something
```

Queries return information:

```cpp
bool isMuted = audioCtrl->IsAudioMuted(userId);    // GET information
bool isHost = participantsCtrl->IsHost(userId);     // GET information
```

So in the Zoom Windows Meeting SDK the audio controller both mutes a user and reports whether that user is muted. Luis uses `MuteAudio` for the noisy attendee and the participants controller's `IsHost` for his second question.